An absent or blank gateway address leaves the Claude Code command-line tool without a Claude for Government (early access) address to offer at sign-in. That address belongs in the `forceLoginGatewayUrl` key, so the administrator fills it in within the managed settings already deployed to the device, and Claude Code is then restarted. Until that is done, the **Cloud gateway** screen displays `Gateway login is required by your organization's policy`.